Bulk contact operations and bulk breakout room creation sit at the deepest point, depth 4, of the object tree in the Zoom Windows Meeting SDK, according to the Zoom plugin in the knowledge-work-plugins repository from Anthropic. For contacts, an app starts at `IAuthService`, passes through `INotificationServiceHelper` and `IPresenceHelper`, and arrives at `IBatchRequestContactHelper`. For rooms, the start is `IMeetingService`, the intermediate steps are `IMeetingBOController` and `IBOCreator`, and the destination is `IBatchCreateBOHelper`.